`--format-error` and `--transform-error` are global flags of the Anthropic CLI (`ant`) that shape error responses from the Claude API. They behave like `--format`, which picks the output format, and `--transform`, which applies a GJSON path, but their target is the error response. In `ant` 2.7.0 or later, `-r` (`--raw-output`) also removes the quotes from a string picked with `--transform-error`.

```sh
ant beta:agents retrieve --agent-id agent_01... --format-error json
```